To learn how much traffic an evaluation can send when OpenAI SDK code is pointed at `https://api.anthropic.com/v1/`, look up Anthropic's standard rate limits for `/v1/messages`. The requests go to the Chat Completions path, but the limits that govern the Claude API's OpenAI SDK compatibility layer are the standard ones for that `/v1/messages` endpoint.